Dark text in `#000000` or `#333333` on white or light backgrounds is the typical look for body content on a finished investment banking slide, while brand colors are allowed in headers and accent areas. If body areas (headers excluded) still show light or white text against bright colors after the data goes in, the placeholder's formatting has carried over by mistake. These color rules and that warning sign come from the pitch-deck skill, which Anthropic ships in the Pitch Agent plugin of its financial-services repository to instruct Claude on filling PowerPoint templates.